**Q: Cowork Data plugin: which skill takes a business question and gives me SQL plus an answer?**

Use `/write-query`. It ships with the Data plugin for Claude Cowork and does three things: it reads your warehouse model, writes the SQL, and answers the business question. A question such as "Why is gross margin down in EMEA this quarter?" is the kind of request it fits. The same plugin has a separate skill, `/explore-data`, for profiling a table, so choose `/write-query` when you have a specific question that needs a query and an answer.